The cost estimator inside a penetration testing report writer multiplies each response's token totals by the requested model's prices. Its author wonders how a declined first attempt shows up.

Under server-side fallback, the beta Messages API feature that reruns a refused request on another model, `usage.iterations` reports each attempt separately. One example response for `claude-opus-5-5` contains:

```json
"usage": {
  "input_tokens": 412,
  "output_tokens": 264,
  "iterations": [
    { "type": "message", "model": "claude-opus-5-5", "input_tokens": 535, "output_tokens": 0 },
    { "type": "fallback_message", "model": "FALLBACK_MODEL_ID", "input_tokens": 412, "output_tokens": 264 }
  ]
}
```

The declined attempt has type `message`, with 535 input tokens and 0 output tokens. The `fallback_message` attempt has 412 and 264, the same figures as the top-level `input_tokens` and `output_tokens`. In this example the 535 appears only in `iterations`. Each attempt is billed at its own model's prices, so the estimator should read the entries one by one.